# How to read a Grep tool call in the Python Agent SDK

`Grep` is the regular-expression search tool that Claude uses under the Python Agent SDK. This input asks for the second batch of 20 lines matching `def handle_`, ignoring case:

```python
{
    "pattern": "def handle_",
    "path": "/home/dev/app/src",
    "glob": "*.py",
    "output_mode": "content",
    "-i": True,
    "-n": True,
    "-C": 2,
    "head_limit": 20,
    "offset": 20,
}
```

1. **Start with what is searched for.** `pattern`, the regular expression, is the only required key. Setting `multiline` turns on multiline mode.
2. **Work out the scope.** `path` names a file or a directory, `glob` filters files by a glob pattern, and `type` selects a file type.
3. **Read the flags.** `-i` makes the search case insensitive, `-n` shows line numbers, and `-o` prints just the matched parts of each line. The integer keys add surrounding lines: `-B` before a match, `-A` after it, and `context` on both sides. `-C` is an alias of `context`.
4. **Apply paging in order.** `offset` skips entries first, and `head_limit` caps what follows. The output confirms this with `appliedOffset` when an offset was applied and `appliedLimit` when the cap truncated the result.
5. **Use the mode to find the results.** `output_mode` is `"content"`, `"files_with_matches"` or `"count"`. All three return one dict shape, with `mode` naming the mode used and the optional keys varying by mode.

For the call above, the matching lines arrive in `content`, `numFiles` is 0 and `filenames` is empty. In `files_with_matches` mode the paths fill `filenames`, and in `count` mode `content` carries per-file counts.